Five tools known in advance, two of them backed by services that start slowly: that setup calls for listing all five in the first Claude API request. The slow pair are marked as deferred, and the others are not, which also avoids the 400 that an entirely deferred set can get. Saving the array exactly as sent and resending it each turn keeps thinking blocks valid on models with preserved thinking (Claude Fable 5.2, Opus 5.5+ and others), which compare replayed blocks with the `tools` sent. The marking is `defer_loading: true`. Requests that include the tool search tool are the exception and omit unavailable tools.